**Decision guide: taking the Daytona quickstart toward production**

The Daytona demo in anthropics/claude-quickstarts runs each managed-agent session in its own Daytona sandbox, launched by a webhook app called `daytona_webhook.py`. Four decisions come up when it moves beyond a trial.

**Where should the app run?** Any place works if it can serve HTTPS and reach the Daytona API; the README names Fly, Render and a VM behind a tunnel. Wherever it lands, its URL must be registered in the Console (Manage -> Webhooks) for `session.status_run_started`, in the same workspace as the environment. The `whsec_...` secret issued there is exported as `ANTHROPIC_WEBHOOK_SECRET` in place of the placeholder, followed by a restart.

**Do missed webhooks need special handling?** The webhook only wakes the app up. Each delivery drains all the work queued in the self-hosted environment, so a single delivery makes up for any that were missed.

**Is the startup delay acceptable?** As written, the app's `_spawn()` function runs `pip install` in every fresh sandbox, and the runner starts 10 to 15 seconds later as a result. For production, the README advises baking the SDK into a custom Daytona image and dropping that line. The two commands that `_spawn()` runs in the sandbox are constants, with nothing from a webhook or a work item interpolated into them.

**Who can create sessions?** The README warns that the environment is the unit of trust. Anyone who can create a session in the workspace with this `environment_id` gets a sandbox, and the operator's Daytona account pays for it.